**Choosing how to answer calls for a session created elsewhere**

Code that takes over a Claude Managed Agents (beta) session from another component has to pick a way of answering tool calls, because sessions whose agent continues working during calls need different handling. The session response holds the answer, as this Python line shows for a `session` object:

```python
print(session.id, session.async_tools.type)  # sesn_01... enabled
```

Unknown `type` values or unfamiliar fields there shouldn't break the code. The field to inspect is `async_tools`, spelled `AsyncTools` in C# and Go and `asyncTools` in Java and PHP.